Henrik reviews a colleague's code for an agent that manages a museum's website. The function rejects one kind of file change, and for everything else it ends by handing back nothing but a pair of braces. He wonders whether that silently approves all other actions.

It doesn't. The function is a `PreToolUse` hook callback in the Claude Agent SDK, code that runs before a tool call. Returning an empty object, `{}`, means the hook makes no decision, so normal permissions apply to that tool call. It is neither an approval nor a denial. The line looks almost the same in both languages:

```python
# Python
return {}
```

```typescript
// TypeScript
return {};
```

This makes `{}` the fitting last line for a callback that returns `permissionDecision: "deny"` in one specific case and has no opinion on the remaining calls.